Vlad Torgovnik, Chief Information Officer at Millennium, commented in August 2026 on the investment firm's work with Anthropic, which includes co-developing a digital risk analyst with Claude. He said the work shows how AI is driving innovation in core parts of Millennium's business "while keeping human judgment at the center of decision making."